**Saving a new resource's ID in a shell variable**

A shell script that creates a Claude API resource often needs the new ID afterward, with no JSON quotes around it. The `ant` CLI handles this with two flags on the create command: one narrows the response to a single field and the other removes the quotes.

```bash
AGENT_ID=$(ant beta:agents create \
  --name "My Agent" \
  --model '{id: claude-opus-5-6}' \
  --transform id --raw-output)
```

The field selector is `--transform`, which takes a GJSON path such as `id`. The quote remover is `--raw-output`. Agents are in beta, which explains the `beta:` prefix.